Company-data assistants and domain assistants, which cover the end customer's company documents or a single field, are promptable on Claude Platform whenever end customers can ask in their own words and receive Claude's answers as written. The narrow subject matter does not alter that result. Such an assistant is non-promptable only if it answers solely from sources the developer controls, checks each reply against those sources, and declines everything else.